**`context_tokens` in Claude Code PreModelSwitch input**

`context_tokens` is a number that Claude Code passes to PreModelSwitch hooks, which run before a requested model switch and require v2.1.251 or later. It counts the tokens that the next request will re-send as its prompt. Claude Code computes it from the last response in the main conversation by adding together that response's input tokens, cache read tokens, cache creation tokens and output tokens. Before the session has produced its first response, the value is `0`. A sample input contains `"context_tokens": 182340`.